**`system:auth-delegator` and cma-dispatcher**

`system:auth-delegator` is the target of a ClusterRoleBinding that Anthropic's `cma-dispatcher` needs on the claim path (`-claim-mode sandbox_claim`). The binding is required in addition to the dispatcher's namespaced Role, and it gives access to Kubernetes TokenReview. On this path a CMA session's sandbox pod authenticates with a projected service-account token, and the dispatcher verifies that token with a TokenReview. The direct path (`-claim-mode direct`) needs no TokenReview access.